**Checking whether a model accepts the `compaction` parameter**

Before sending the top-level `compaction` parameter in a request, a client can check in the Claude platform's beta Models API whether the chosen model accepts it. The answer comes as an overall `supported` boolean, together with a separate entry for each `compaction.type` value that is supported. The entry for the summarize type is named `summarize` and carries its own `supported` boolean. The object that groups these fields is `BetaCompactionCapability`.